**Q: Tried to pull a Claude batch's output and it's gone, though `ended_at` was only 28 and a half days ago. Why?**

The clock probably started earlier than you counted. Results from the Message Batches API are available for 29 days from the batch's `created_at` timestamp, and `ended_at` plays no part. Since processing can take up to 24 hours, a slow batch uses part of that window before its results exist.

Once the 29 days pass, the results are no longer available for download. Compute your retrieval deadline from `created_at`. Batch results also follow Anthropic's data retention policy.